If Cowork still reports a missing requirement right after the QEMU packages were installed, the app needs a restart; if the change was joining the `kvm` group, the step is to log out and back in. The reason is timing: the beta Claude desktop app for Linux tests what Cowork (its feature for longer agentic tasks) needs only once, when the app starts.